Some tasks require Claude to take action on webpages and never leave them, and some involve pages whose content is assembled by JavaScript. Both kinds call for a real browser, run by the developer's application, that Claude can navigate, read, and interact with. On Claude Platform, the feature suited to these cases is the browser use tool, `browser_toolset_20260801`.